Enterprise Frontier Safeguards (EFS) for customer traffic (beta) requires every customer to be eligible when two conditions hold. The offering is promptable, meaning end users can send Claude open-ended prompts and get open-ended output, and the company serving Claude holds the key and bucket. On this path the company onboards each customer by getting that customer's user profile approved. A user profile is the API record that separates one customer's requests from others.